**Q: In my Python MCP client I was going to just divide progress by total for a percentage. The total is always there, right?**

Not always. In the Python SDK for the Model Context Protocol (MCP), a progress callback is an async function with the parameters `progress: float`, `total: float | None` and `message: str | None`, so `total` can arrive as None. Check for that before dividing, and show only the raw `progress` value when no total exists:

```python
async def print_progress_callback(
    progress: float, total: float | None, message: str | None
):
    if total is not None:
        percentage = (progress / total) * 100
        print(f"Progress: {progress}/{total} ({percentage:.1f}%)")
    else:
        print(f"Progress: {progress}")
```

Pass this function as the `progress_callback` argument of `session.call_tool()` so that it handles updates for that tool call.